**`allowManagedReadPathsOnly` and `allowManagedDomainsOnly`**

`allowManagedReadPathsOnly` and `allowManagedDomainsOnly` are managed-only locks for the Claude Code sandbox. The first limits the `allowRead` path list to entries from managed settings, which are the settings an organization deploys. The second applies the same limit to allowed domains. They are exceptions to the usual behavior, in which Claude Code merges the sandbox lists across the settings files a session loads. Excluded settings sources are also left out of that merge.